**How subagents treat messages from their launching agent**

Subagents in Claude Code 2.1.198 (July 1, 2026) began treating messages from the agent that launched them as normal task direction. One limit stayed in place through this change: a message from an agent was still never treated as the user's approval. The launching agent could therefore direct the work but could not approve on the user's behalf.